**Q: What is the "Context Graph" in the Jedify plugin for Claude, and what goes into it?**

Context Graph is the name that Jedify's Claude marketplace listing gives to the structure that Jedify builds from an organization's information. According to the listing, five kinds of things are connected into it: metrics, entities, business rules, terminology and source systems. The listing calls the result a "living Context Graph." Through this graph, Jedify says it gives users and their AI agents a governed context layer that sits over the organization's data and knowledge. The graph therefore covers business meaning, such as rules and terms, as well as the systems that the data comes from.